A coding session that runs for many turns keeps growing, since the history is resent to the Claude API with each request. On Fable / Mythos 5/5.1/5.2, Opus 4.6+ and Sonnet 4.6+, a beta feature can condense the older part: when input tokens hit the trigger, 150K by default, the API summarizes earlier context server-side and automatically. The feature is called compaction, and it depends on the client sending back the `compaction` block that the API returns.